`OpportunityContactRole` is the Salesforce object through which a contact joins an opportunity, which is Salesforce's record of a deal. The `crm-autopilot` skill in Anthropic's small-business plugin reads these roles with a child subquery:

```sql
SELECT Id, (SELECT ContactId, Role FROM OpportunityContactRoles) FROM Opportunity WHERE Id = ...
```

The result shows whether the people on an email or in a meeting are on the opportunity. When a participant is missing, the skill tells Claude to propose adding that person and never to add anyone silently.